**The `skip style` instruction in Claude Code review prompts**

`skip style` is the part of a Claude Code review prompt that tells the reviewer to leave stylistic findings out of its report. Keep it in the prompt. A reviewer asked to find problems will always find something, and if you fix every finding, the code gains extra abstraction layers and tests for cases that can't happen. The instruction closes prompts like this one:

```text
use a subagent to review the rate limiter diff against SPEC.md, check every requirement is implemented and the listed edge cases have tests, report gaps that affect correctness and skip style
```